**Worked example: planning a meeting bot with plan-zoom-integration**

Suppose a team wants to build a bot that processes Zoom meetings in real time and needs a build plan. The plan-zoom-integration skill, from the partner-built Zoom plugin in Anthropic's knowledge-work-plugins repository, gives Claude a six-step workflow to follow for such a request.

1. **Flow and criteria.** Claude first captures the target user flow for the bot and the criteria by which the team will judge success.
2. **Surface.** Next it chooses the correct Zoom surface for the bot, together with any supporting services.
3. **Auth.** The third step defines the auth requirements, the scopes, and the assumptions being made about accounts.
4. **Phases.** Claude breaks the bot's implementation into the four phases that the skill names: prototype, core integration, reliability, and launch.
5. **Risks.** The skill says to call out hard risks early. The ones it names are OAuth setup, webhook verification, SDK environment limits, marketplace review, or MCP client constraints.
6. **Ending.** The plan finishes with the smallest deliverable that proves the architecture.

Steps four and six do different work. The four phases lay out the whole route from a prototype of the bot through to launch, while the final step picks out the smallest piece that shows the chosen architecture is sound. The skill's wording for that instruction is "End with the smallest deliverable that proves the architecture." Nothing in the six steps is specific to bots, since the skill is written to create a practical build plan for a Zoom integration or app in general.